Before he lets his team connect Claude to the firm's deal records, an operations director has two questions: what will colleagues be able to do, and will their existing access levels still count? The Claude marketplace listing for Metal addresses both. It names five uses: finding relevant firm history, inspecting source documents, reviewing deal context, mapping contacts and running approved workflows. On access, the listing states that this happens "while respecting each user's Metal permissions." By that description, permissions apply per person, so a junior analyst and a senior partner each work under their own Metal permissions. The director should also note the word "approved" in the last use: the listing's claim covers running approved workflows. These statements are Metal's description of itself on claude.com.